**I'm browsing an `ext-` repo for MCP and its name says nothing about maturity. How do I tell whether an extension is settled?**

Look at the directory that contains the extension's specification. Under SEP-3392 (created 2026-09-25), a Model Context Protocol extension inside an `ext-<area>` repository shows its stage through its path: `specification/experimental/`, `specification/beta/` or `specification/stable/`. An illustrative layout, with made-up extension names:

```
ext-tasks/
  specification/
    experimental/
      partial-results.md
    beta/
      steering.md
    stable/
      tasks/
```

Here a single repository holds three extensions at three different stages. The repository name carries no stage, so nothing gets renamed when an extension such as `steering` moves from Beta to Stable.